nCino Mortgage LO MCP, a plugin in the Claude marketplace, lets loan officers handle their nCino mortgage pipeline by talking with Claude. Its listing names five kinds of work: searching and triaging loans, checking loan status and detail, reassigning loans, updating borrowers, and checking verification status. All five are done through conversation, which the listing presents as the alternative to clicking through the pipeline.